Serving many clients' websites, a freelance web studio has begun defining a separate agent for each client's code, looking for a spot in the agent definition to name the project.

Claude Managed Agents mounts a GitHub repository at session creation rather than on the agent. The studio can define the agent once and name the repository each time a session starts. In the TypeScript SDK:

```ts
const session = await client.beta.sessions.create({
  agent: agent.id,
  environment_id: envId,
  vault_ids: [vaultId],
  resources: [
    {
      type: 'github_repository',
      url: 'https://github.com/owner/repo',
      authorization_token: process.env.GITHUB_TOKEN,
      checkout: { type: 'branch', name: 'main' },
    },
  ],
});
```

`agent` and `environment_id` identify the agent and its container configuration. `vault_ids` attaches the vault holding the GitHub MCP OAuth credential, which is distinct from the clone token in `authorization_token`. The repository stays attached for the session's lifetime, so a different client's project gets a new session.